Priya administers Claude for a logistics company, and each morning her manager asks which team projects saw activity. She has been collecting the answer by messaging project owners one at a time.

The Claude API has a beta endpoint for this, Get Project Usage: `GET /v1/organizations/analytics/projects`. It returns activity metrics for each project in the new projects experience for a given day. Rows are sorted by project ID by default, and longer result sets come back in pages linked by a cursor. Two conditions apply: her organization must be on a Claude Enterprise plan, and her API key needs the `read:analytics` scope.

```bash
curl -G https://api.anthropic.com/v1/organizations/analytics/projects \
    -d 'date=2026-03-10' \
    -H 'anthropic-version: 2026-10-21' \
    -H "Authorization: Bearer $ANTHROPIC_API_KEY"
```

Each entry in the `data` array describes one project, with fields such as `message_count` and `distinct_user_count`.